**Our program manager got us verified as a nonprofit, but our existing Claude Team account is still billed at full price. Shouldn't the discount kick in automatically?**

It doesn't. Approval alone leaves the price of a full-priced Claude account unchanged. On a Team plan, an owner also has to apply nonprofit pricing while signed in with the email address used for verification.

Your program manager did the verifying, so check their role first. If they aren't an owner of the account, make them one, and then have them sign in with the verification email and apply nonprofit pricing. Organizations on an Enterprise plan reach out to Anthropic's support team instead, and support can also help Team customers who get stuck.